**Before sending user-submitted links to Claude for fetching, I'd like to validate them myself. What shape must a URL have?**

Two of the web fetch tool's error codes concern the form of the input, so check for both. Length comes first: the maximum is 250 characters, and a longer URL returns `url_too_long`. Then check validity: a malformed URL, or one whose scheme isn't HTTP or HTTPS, returns `invalid_tool_input`. Those are examples of invalid input, not a complete list. The Claude API reports either code inside the `web_fetch_tool_result` block of an HTTP 200 response. Passing these checks doesn't guarantee a fetch, since a well-formed URL can still be blocked (`url_not_allowed`) or fail with an HTTP error (`url_not_accessible`).